A security architect must decide what to lock down when letting an AI agent investigate incidents. Restricting too little feels unsafe, and scripting every move seems to waste the model's abilities.

Anthropic's Detection Platform Engineering team drew the line in a specific place for CLUE (Claude Looks Up Evidence), its Claude-powered detection and response platform. The key, according to Anthropic, is giving Claude boundaries while leaving the strategy open. The boundaries are two things: what tools Claude can use and what data it can access. How Claude orders and pursues an investigation within those limits is left to it. The team arrived at this after noticing that Claude, given tools and a goal, often followed paths they would not have prescribed. Anthropic said this insight shapes where the team is taking CLUE next.